Working over SSH in a plain text editor with no auto-import, a developer adds tracing options to a real-estate listing generator written in Java. She has to type each import by hand and guesses that every tracing-related class of the Claude client sits in a single package.

Her guess is right for three classes out of four. In the Anthropic Java SDK, the OpenTelemetry classes `OpenTelemetryOptions`, `OpenTelemetryContentMode` and `OpenTelemetryRequestOptions` are in `com.anthropic.core.opentelemetry`. The fourth class she needs, `RequestOptions`, is one level up in `com.anthropic.core`.

```java
import com.anthropic.core.RequestOptions;
import com.anthropic.core.opentelemetry.OpenTelemetryContentMode;
import com.anthropic.core.opentelemetry.OpenTelemetryOptions;
import com.anthropic.core.opentelemetry.OpenTelemetryRequestOptions;
```

`OpenTelemetryOptions` and `OpenTelemetryContentMode` are used when a client is built. `OpenTelemetryRequestOptions` goes inside `RequestOptions` for a single call, for example to set a conversation ID with `.conversationId("conv_42")`.